**`BetaMessageParam["content"]` includes `undefined` in `@anthropic-ai/sdk` v1**

`BetaMessageParam["content"]` covers `undefined` in v1 of the Claude API TypeScript SDK (API version `2026-10-21`), since the `content` of a beta system message is optional. When a type should describe the content of a user or assistant message, `BetaMessageContentParam` is the one to use. The same `undefined` affects code that iterates over blocks: confirm that you have an array before mapping, instead of merely excluding strings.

```typescript
const types = Array.isArray(message.content) ? message.content.map((block) => block.type) : [];
```